`anthropic-java-google-cloud`, currently in beta, is the Anthropic Java SDK artifact for Claude Models on Google Cloud (Anthropic managed). It is a different artifact from `anthropic-java-vertex`, which matches Vertex. Add it next to the base `anthropic-java` dependency and give both the same version, such as 3.24.0. The `GoogleCredentials` class lives outside the `com.anthropic` packages, in `com.google.auth.oauth2`.

```java
import com.google.auth.oauth2.GoogleCredentials;
```